Amara volunteers at a library and is building a reading-suggestion helper on the Anthropic API with Python. She has been gluing every exchange into one long string, with home-made labels to show who said what.

The API already has a structure for this. Messages represent the conversation with Claude much as a chat application does, and there are two types. User messages hold the human-written content sent to Claude, such as a patron's question. Assistant messages hold responses that Claude has generated.

In the Anthropic Python SDK, Amara's conversation history becomes a list in which each entry is marked with its type:

```python
messages = [
    {"role": "user", "content": "Suggest a short mystery novel."},
    {"role": "assistant", "content": "Do you prefer classic or modern?"},
    {"role": "user", "content": "Classic."}
]
```

She passes this list as the `messages` parameter of `client.messages.create()`.